If one version of a skill on Claude Platform turns out to be a mistake, the Skills API can target that version alone. `DELETE /v1/skills/{id}` would be the wrong call, because that is Delete Skill and its target is the skill itself. The right request extends the path down to the version, as in `DELETE /v1/skills/{id}/versions/{version}`, and this operation is named Delete Version.